A graduate student wants to download structures of small engineered proteins that are not drugs, to set beside her own designs. The developability panel in the Binder Gauntlet back-tests (anthropics/life-sciences, `binder-gauntlet/backtests.md`) gives eight research references, each with a PDB entry:

- DBL1_03 and DBL2_02, de novo PD-L1 binders: 7XYQ and 7XAD
- Top7, a de novo fold that is not a binder: 1QYS
- an anti-EGFR adnectin: 3QWQ
- the anti-HER2 DARPin H10-2-G: 4HRN
- an unselected consensus DARPin: 2QYJ
- the anti-HER2 affibody ZHER2:342: 3MZW
- an anti-CTLA-4 anticalin: 3BX7

The engineered scaffolds stand in for clinical scaffold drugs of the same classes whose sequences are not public. Top7 and the consensus DARPin have no partner chain in the structure used. The other six come with their targets.